A developer maintains a notebook-style tool for ecology researchers that shows one panel for each action Claude takes in its sandbox. She wants command output in a terminal panel and file changes in a separate panel, and her workaround is guessing from the text of each result.

The response types of the Claude API's code execution tool, which runs code in a sandboxed container, already make that distinction on current versions (`code_execution_20250825` or later). Bash commands produce `bash_code_execution_result`. File operations produce types matching the pattern `text_editor_code_execution_*_result`. The legacy `code_execution_20250522` returned `code_execution_result` instead.

A Bash result looks like this, with the result type nested in `content`:

```json
{
  "type": "bash_code_execution_tool_result",
  "tool_use_id": "srvtoolu_xyz789",
  "content": {
    "type": "bash_code_execution_result",
    "stdout": "   A  B  C\n0  1  2  3\n1  4  5  6",
    "stderr": "",
    "return_code": 0,
    "content": []
  }
}
```

She can route panels by type name.